**Q: Experienced with HTTP middleware stacks, new to Claude's. When the refusal fallback fires a retry, does it re-enter the stack from the top?**

A: It doesn't. A retry from the client-side refusal fallback middleware (beta), which resends a refused request to another model, travels only through middleware registered after it. Anything you registered earlier isn't run for the retry, so place middleware that must see each attempt later in the order. Register the fallback middleware on the client as well. A cloud platform's client rewrites requests, and registering on the client lets the fallback middleware get the request before that rewrite takes place.